**Drafting a test matrix. Which Claude models have classifier refusals in both the Messages API and Managed Agents?**

On the Claude API, nine models are listed under both:

- Claude Fable 5.2, Claude Fable 5.1 and Claude Fable 5
- Claude Opus 5.6, Claude Opus 5.5 and Claude Opus 5
- Claude Sonnet 5.6 and Claude Sonnet 5.5
- Claude Haiku 5.5

A classifier refusal happens when a safety check declines a request, leaving a response with no answer or a partial one. The status differs by API: Available in the Messages API and Beta in Managed Agents. The Messages API also lists Claude Mythos 5.2, Mythos 5.1 and Mythos 5, which Managed Agents does not. This list is for the Claude API; other platforms, such as Amazon Bedrock, have their own model lists.